During a chat, Claude may offer to set up a set of plugins and interactive viewers for data analysis and literature search, either because the question fits them or because the user asked. That offer opens setup for Claude Science. Waiting for the offer is unnecessary, since turning on Claude Science at claude.ai/science opens setup as well. That address is also the route for someone who previously chose **Not now** and has since decided to add it.